Two separate needs involve Microsoft Purview sensitivity labels on files uploaded to Claude. Reviewing which labels a file carried when a member uploaded it is a job for the Compliance API, whose label reporting is a Claude Enterprise beta. Deciding whether an upload is permitted or refused because of its label, for instance Confidential, is handled elsewhere. The feature for that decision is label checks in Inference hooks.